`client.Beta.Agents.Archive` archives an agent in Claude Managed Agents when called from the Go SDK, where it belongs to the beta namespace. Three arguments go in: a context, the ID of the agent, and `anthropic.BetaAgentArchiveParams{}`, which is left empty here. The example discards the first return value and checks the error.

```go
_, err = client.Beta.Agents.Archive(ctx, agent.ID, anthropic.BetaAgentArchiveParams{})
if err != nil {
    panic(err)
}
```